**Which org is my ant CLI signed in to?**

*I work across a couple of Claude Platform organizations and several workspaces, and I can't remember which one I picked when I last ran `ant auth login`. Before I fire off requests, how can I check?*

One command answers that:

```bash
ant auth status
```

It confirms both the organization and the workspace that the `ant` CLI is logged in to. Run it before you use your CLI credentials for Claude API calls, such as `curl` requests that send the CLI's access token. The same command also gives a warning when an environment variable is overriding your login.